To save tokens, a data engineer told her pipeline-debugging agent to boil every long session down to three sentences. Later in one session the agent proposed a fix that broke on a date-format quirk in a vendor file. A colleague had mentioned that quirk in passing early on, and the short summary had left it out.

She had run into the central trade-off of compaction, the strategy of summarizing a conversation near the context window limit and restarting from that summary. The choice is between what the summary must retain and what it can safely drop. Overly aggressive compaction can lose subtle but critical context whose importance only becomes apparent later.

With compaction on the Claude API, what survives depends on the compaction prompt. She can drop the three-sentence cap and name what must stay, such as key decisions, facts learned and open threads.